The Claude marketplace plugin "What If the Odds-Maker Built This" includes one skill, named `what-if-the-odds-maker-built-this`. According to the skill's description, it should be loaded for decisions based on a comparison of two sampled groups. The description counts raw counts among such comparisons and gives three examples: purchases per visit, signups per visitor and failures per attempt.